**Q: Works for me, fails for my manager. Same new Sign in with Claude app. Why?**

You're probably on the test user list and your manager isn't. An OAuth app for Sign in with Claude (beta) starts in testing, where only test users can sign in, and the person who created it is listed automatically. Being a colleague doesn't grant access.

Fix it in the Claude Console:

1. Open the app's **Settings** tab and find **Test users**.
2. Enter the email address of your manager's Claude account and click **Add**.
3. Click **Save changes**.

The list holds up to 10 people. The address has to match the account's address exactly, apart from letter case, so `name+test@example.com` and `name@example.com` count as different addresses.